Token usage across a date range, broken out by dimension, is what the Claude API returns from the beta organization analytics call GET `/v1/organizations/analytics/usage`. For any one row, two things are described by separate object types: the dimension values that the row is broken out by, and the token usage itself. The first belongs to `BetaAnalyticsUsageGroup`, while the token usage of that single row belongs to `BetaAnalyticsUsageMetrics`.